While prototyping, a support-tools developer named Wen pointed her Claude Code plugin's MCP (Model Context Protocol) server entry at a remote staging host over `http://` and pasted a real token straight into a header. Weeks later she is ready to share the plugin and wants to find shortcuts like these.

On Claude Code v2.1.281 or later, `claude plugin validate` checks the plugin's MCP server entries and warns about both. One warning covers an `http://` or `ws://` URL to a non-loopback host, meaning a host other than the local machine itself. Another covers a header value that looks like a literal credential.

```bash
claude plugin validate ./my-plugin
```

Both findings are warnings and not errors, so Wen has to read the output and not only look for a failure. In CI, passing `--strict` turns warnings into failures.